An exception inside a custom tool does not go unreported in the TypeScript reference loop for Claude Managed Agents (beta). The loop catches it, sets the text to `Tool failed: ${error}` and flags the reply with `is_error: true`. Blank output is covered as well, by substituting "(no output)". In every case the text travels in a `content` array with a single text block, and the call's ID goes in `custom_tool_use_id`. The event carrying these fields back to the session is `user.custom_tool_result`:

```typescript
{ type: "user.custom_tool_result", custom_tool_use_id: call.id, content: [{ type: "text", text: text || "(no output)" }], is_error: isError }
```